The Skills IAM actions on Claude Platform on AWS are `CreateSkill`, `GetSkill`, `ListSkills`, `UpdateSkill` and `DeleteSkill`. `CreateSkill` authorizes `POST /v1/skills`, `ListSkills` authorizes `GET /v1/skills`, and `DeleteSkill` authorizes `DELETE /v1/skills/{id}`. `GetSkill` authorizes four routes:

- `GET /v1/skills/{id}`
- `GET /v1/skills/{id}/versions`
- `GET /v1/skills/{id}/versions/{version}`
- `GET /v1/skills/{id}/versions/{version}/content`

Since the last one downloads content, a read-only principal can obtain skill bytes.